# The Four Playground Templates Compared

Anthropic's Playground plugin for Claude Code provides a playground skill that builds playgrounds, which are self-contained HTML files where a user sets options through controls and copies out a prompt. The skill includes four templates for common playground types: `design-playground`, `data-explorer`, `concept-map`, and `document-critique`.

| Template | Purpose | What it covers |
|---|---|---|
| `design-playground` | Visual design decisions | Components, layouts, spacing, color, typography |
| `data-explorer` | Data and query building | SQL, APIs, pipelines, regex |
| `concept-map` | Learning and exploration | Concept maps, knowledge gaps, scope mapping |
| `document-critique` | Document review | Suggestions with an approve/reject/comment workflow |

The templates differ mainly in the material that the user works with. With `design-playground`, the subject is how something looks, from whole layouts and components down to spacing, color, and typography. The `data-explorer` template turns to data and queries, and its range takes in SQL, APIs, pipelines, and regex.

The other two deal with ideas and writing. Learning and exploration are the purpose of `concept-map`, which handles concept maps, knowledge gaps, and scope mapping. Reviewing a document is the job of `document-critique`, and it is the one template of the four that is described by its workflow: it presents suggestions that the user can approve, reject, or comment on.